**What happens to the tunnel token when an MCP tunnel is archived?**

*Fairly new to all this. If I archive my MCP tunnel using the Claude API, does its token keep working? I have it saved in a config file and wondered if it would be useful again later.*

The saved token won't be useful again. Archiving an MCP tunnel through the Claude Tunnels API, with `POST /v1/tunnels/{tunnel_id}/archive`, invalidates the tunnel token, meaning the token that belongs to that tunnel. The archival cannot be reversed, so there is no unarchive step that would make the token valid again, and you can remove it from your config file. This API is a research preview that requires the `anthropic-beta: mcp-tunnels-2026-06-22` header and may change without a deprecation period.